A video-conferencing app produces a fixed recap after every call, written by Claude from the developer's own instructions. A side panel also hosts an open chat where users ask Claude for anything. Because most usage is the recap, the developer wants to label the whole app as tightly limited when offering Enterprise Frontier Safeguards (EFS).

Classification on Claude Platform happens per offering, so one label for the product won't do. An offering is promptable when end customers (your own customers) give open-ended instructions and get open-ended output. It is non-promptable when the product reliably limits one or both.

Here the recap is non-promptable and the chat is promptable. The recap's limits don't carry over to the chat. The developer classifies the two separately and applies the EFS requirements that match each.